**I've been prompting Claude for a while and know the individual techniques, but my trouble is combining them into big, messy prompts for actual work. Does Anthropic teach that anywhere? Our team is on Google Vertex, if that matters.**

The course that fits is "Real world prompting," third in Anthropic's anthropics/courses repository on GitHub. It teaches how to incorporate prompting techniques into complex, real-world prompts. A Google Vertex version exists on the repository's `vertex` branch, and the README links to it here:

```
https://github.com/anthropics/courses/tree/vertex/real_world_prompting
```

Anthropic's suggested order places this course right after the Prompt engineering interactive tutorial, which is the step-by-step guide to key prompting techniques, and right before Prompt evaluations.